A game studio's player support bot, written in Go, connects to an MCP server with many tools. The bot only needs to search tickets. Its developer has been telling Claude in the prompt to ignore the rest and would prefer to turn them off in the request.

The MCP Connector (beta) on the Claude API supports an allowlist. On `BetaMCPToolsetParam`, `DefaultConfig` disables tools by default, and `Configs`, a map keyed by tool name, enables the chosen ones:

```go
{OfMCPToolset: &anthropic.BetaMCPToolsetParam{
    MCPServerName: "my-server",
    DefaultConfig: anthropic.BetaMCPToolDefaultConfigParam{Enabled: anthropic.Bool(false)},
    Configs:       map[string]anthropic.BetaMCPToolConfigParam{"search_tickets": {Enabled: anthropic.Bool(true)}},
}},
```

Only `search_tickets` is enabled here, and another map entry would allow a second tool. In the Anthropic Go SDK this entry sits in `Tools` on `client.Beta.Messages.New`, alongside an `MCPServers` entry named `my-server` and the `anthropic.AnthropicBetaMCPClient2025_11_20` beta.